Two practices improve a draft from Claude Cowork, such as a sprint retro or an on-call handoff. The first is adding an example to match: drop a document you like into the working folder, and Claude follows its structure and voice. The second is asking Claude to flag uncertainty: add "flag anything you're not confident about" to the prompt, and you know where to look first when you review the draft.